Showing Claude's unrestricted replies next to catalog results turns a shopping product into a promptable offering on Claude Platform. Without those replies, a product that takes a shopper's freely worded request and answers with matching listings from the developer's catalog has limited output, which makes it non-promptable. This one design choice, listings alone versus listings plus unrestricted replies, separates the two classifications for a retail shopping assistant.